Repeating the incumbent Claude configuration on the eval, or computing pass@k over results files that already exist, is work that belongs ahead of any search across models and effort levels. Without it, the margin over the quality floor and the rule for promoting a cheaper configuration have no number behind them. The variation can be sizable: a recorded example on a small eval set showed a swing near 8 points and ±6 across repeats, from sampling alone. The quantity those repeats produce is the noise bar.